After a user invokes a template such as "Plan a vacation", new text has to enter the conversation for the model to follow. In Model Context Protocol (MCP) version 2026-07-28 the server supplies that text and the AI application inserts it. It arrives as the `messages` array in the server's answer to `prompts/get`, next to `resultType`, `description` and a `_meta` entry giving the server's name and version. The `result` object has this form, with text values elided:

```json
{
  "resultType": "complete",
  "description": "...",
  "messages": [
    { "role": "user", "content": { "type": "text", "text": "..." } }
  ],
  "_meta": {
    "io.modelcontextprotocol/serverInfo": { "name": "travel-server", "version": "1.0.0" }
  }
}
```